**Q: My validator rejects thinking blocks without a signature, and now it's firing**

I wrote a check that every `thinking` block from the Claude API has a signature. Since enabling Resumable Messages on `claude-opus-5-6`, it sometimes trips when a turn stops mid-reasoning. Is the response corrupted?

**A:** No, the check is stricter than the feature allows. Resumable Messages is a beta (header `resumption-2026-10-08`) in which a turn can pause and later continue from a resumption token. If the pause leaves a `thinking` block incomplete, that block comes without a signature. The API delivers the signature once the block completes. Limit your validation to complete `thinking` blocks, and treat an unsigned incomplete one as normal for a paused turn.